Opus 4.8 on the Anthropic API is an exception to how Claude Code's fast mode handles model switches. Most unsupported models turn the high-speed configuration off, but fast mode stays on through a switch to Opus 4.8. It also comes back when your saved preference is on and per-session opt-in (a reset of fast mode each session) isn't set. Requests fail while it is on. To use Opus 4.8 at standard speed, run:

```
/fast off
```